No data beyond a type name comes with the final event of a raw Claude API stream over HTTP, so a client should not look there for details about the message. That closing Server-Sent Event is `message_stop`, and its whole payload is `{"type":"message_stop"}`. The message object is sent at the other end of the stream, in the very first event, which is named `message_start`:

```
{"type":"message_start","message":{"id":"msg_...","type":"message",...}}
```